Before a first-year graduate student feeds his own sequencing files into an RNA analysis workflow, he wants proof that it runs on his workstation. He also needs to know whether he can check before lunch.

The nextflow-development skill in Anthropic's Bio-Research plugin has a reference page for nf-core/rnaseq 3.22.2 that gives a test command for this purpose:

```bash
nextflow run nf-core/rnaseq -r 3.22.2 -profile test,docker --outdir test_rnaseq
```

The `-r 3.22.2` flag fixes the pipeline version, `-profile test,docker` selects the test and Docker profiles together, and `--outdir test_rnaseq` names the output directory. According to the reference, the run is expected to take about 15 minutes and creates `multiqc/multiqc_report.html`, the MultiQC report that summarizes quality control. The student can look for that file to confirm that the test produced its expected result.